Claude Corps is funded and managed by Anthropic in partnership with CodePath. The program places AI-trained, early-career fellows inside nonprofit organizations for a 12-month fellowship. Within that arrangement, CodePath serves as the employer of record for the fellows, the term for the organization that formally employs them.